**How can I check from a script which managed settings mode our org uses for Claude Code?**

Call the Claude API endpoint Get Claude Code Managed Settings Configuration: `GET /v1/organizations/claude_code/managed_settings/configuration`. It returns two things about your organization. One is the Claude Code managed settings mode, which says how settings are served to members. The other is the RBAC Group order, the precedence list of groups that have settings. The endpoint belongs to the Claude Code Managed Settings API, which is in beta and open only to Claude Enterprise organizations, so confirm that your organization is a Claude Enterprise one before you build on it. Each request needs the header `anthropic-beta: ce-claude-code-managed-settings-2026-10-06`.